A developer who wants an application to use external tools and data sources, such as GitHub repository data, does not need application code that deals with protocol details or passes messages to and from tool-providing servers. Under the Model Context Protocol (MCP), that work is handed to a dedicated component so the application's own logic stays the focus. The component that absorbs this communication work is the MCP client.